**AWS CLI command for creating a Claude CMEK key? And what value do I hand to the person adding it in Claude?**

Save the key policy for your customer-managed encryption key (CMEK) as `key-policy.json`, then run this with `<REGION>` set to the key's region:

```bash
aws kms create-key \
  --region <REGION> \
  --description "Anthropic CMEK" \
  --key-usage ENCRYPT_DECRYPT \
  --policy file://key-policy.json
```

Whoever adds the key in Claude needs its ARN, which the output returns as `KeyMetadata.Arn`. In the AWS KMS console, you get the same value by opening the key under **Customer managed keys**.